Since March, a fitness-studio chain has been collecting new Claude organization events in its warehouse. The analyst now wants the months before March too, but the collector only ever moves toward today.

A backfill of the Compliance API Activity Feed uses the other pair of cursor fields. Incremental reads send `first_id` as `before_id` to get activities newer than the cursor. To walk the opposite way, persist `last_id` and send it as `after_id`:

```bash
# after_id is the last_id from a previous response
curl --fail-with-body -sS -G \
  "https://api.anthropic.com/v1/compliance/activities" \
  -H "x-api-key: $ANTHROPIC_COMPLIANCE_ACCESS_KEY" \
  -H "anthropic-version: 2026-10-21" \
  --data-urlencode "limit=5000" \
  --data-urlencode "after_id=activity_01DeFgHjKmNpQrStUvWxYzAb"
```

Repeat until `has_more` is `false`. Activities are retained for 6 years, and recording begins when the Compliance API is first enabled for the organization; only Access Transparency events, for enrolled organizations, can predate that.